**Questions and answers about Claude Academy's "AI capabilities and limitations" lesson**

*Who is the lesson for?*
It belongs to the AI Fluency for K-12 Educators course on Claude Academy.

*How long is the video, and what does it cover?*
The video runs 12 minutes. It introduces what generative AI is, how it works at a high level, and what that means for how you use it.

*What should a learner be able to do afterward?*
There are three goals. A learner should be able to define generative AI and say how it differs from other types of AI, to recognize its key characteristics and technological foundations, and to identify the major capabilities and limitations of current generative AI.

*How does the lesson separate generative AI from other AI?*
The distinction is creation. Instead of just looking up or analyzing existing data, generative AI makes new content, and text, images and code are the examples given.

*Is there anything to do besides watch?*
Yes. An exercise called "Testing the edges" has the educator run three quick tests in a chat with Claude.

*What does the reflection ask?*
Learners name two tasks: one that they will hand off to AI and one that they will verify. They are asked to draw on what they now understand about how AI works, including its training data and its tendency to sound confident when it is wrong.

*What comes next in the course?*
The following lesson starts to explore the Description-Discernment loop.